**Q: Turned on the logging policy for Office telemetry. Where do the files go?**

Once the `EnableLogging` policy is on, open this folder on the Windows machine:

```text
%LOCALAPPDATA%\Microsoft\Office\16.0\Telemetry
```

That is the location of the Office Telemetry Log, which can list add-in CPU and runtime error events. When you investigate a crash or hang with Claude for M365, look for events near the time the user reported. The log records events only after `EnableLogging` is turned on, so a problem from before you enabled the policy will not appear there. This record exists on Windows only.